**Approving an increase request**

With `POST /v1/organizations/spend_limit_increase_requests/{id}/approve`, the Spend Limits API resolves a Claude Enterprise member's pending request for a higher limit and writes that member's per-user override in the same call. Prefer it to `POST /v1/organizations/spend_limits` whenever a request is pending, since the direct write leaves the request open. The new cap goes in `amount`, a string in minor units such as cents. In the Python SDK's beta namespace:

```python
client = anthropic.Anthropic()

increase_request = client.beta.organization.spend_limits.increase_requests.approve(
    "slir_01AbCdEfGhIjKlMnOpQrSt", amount="75000", suppress_notification=True
)
```

Pass `suppress_notification` when your own system notifies the requester.